**Q: We're preparing an MCP server as a directory entry and expect heavy traffic. A colleague told me DCR works with Claude but isn't the best choice for us. Is she right?**

She is. Claude's MCP client supports both `oauth_dcr` (Dynamic Client Registration) and `oauth_cimd` (Client ID Metadata Document), but the auth reference in Anthropic's `build-mcp-server` skill recommends CIMD over DCR for directory entries. For high-volume directory entries it says to prefer either CIMD or Anthropic-held credentials. The reason it gives is how DCR behaves: it registers a new client on every fresh connection. DCR remains a supported type, so this is a recommendation for directory entries and not a restriction.